A small studio is building a language-tutoring app. Moments ago, its lead developer created a new Claude Platform organization. He then opened the Verification Portal, where cloud accounts are linked and verified, and rechecked the studio's linked cloud account so that it would pick up the new organization. He clicked **Refresh** and got this:

“No Claude Platform organization was found for this account”

His first thought was to start drafting a support ticket. For an organization that was created recently, the fix is simpler: let a few minutes pass, and then click **Refresh** on the same linked account again.

This advice depends on the organization being new, which is true in the studio's case. If he needs more help afterward, he can contact his Anthropic account team or Anthropic support, giving his organization's name, the account's ID, and the exact message.